**Writing a host checklist for memory stores on our self-hosted Managed Agents SDK worker. I have "add each store's folder to `allowed_roots`" and "any OS". Correct?**

Both items need fixing. Drop the first one, because `EnvironmentWorker`, the SDK's worker loop for Claude Managed Agents, puts the session's memory store directories into the `allowed_roots` and `read_only_roots` lists itself. Those lists govern the file tools (`read`, `write`, `edit`, `glob`, `grep`) and place no limit on `bash`.

Replace "any OS" with two real requirements. The host must be POSIX, meaning Linux or macOS, and `/mnt/memory` must be writable. Windows is ruled out for memory stores since the worker opens memory files with `O_NOFOLLOW`. The SDK helpers also need `/bin/bash` at that exact path, so add that line as well.